`runner_pool_restricted` is an error that the Claude Tag API (beta, Claude Enterprise only) can return while you reset a Slack channel. A reset means clearing each setting on the channel, which keeps its sessions and memory; a reply mode is left out because it can't be cleared. On `runner_pool_restricted`, resend the request without the environment setting. Once reset, the channel inherits whether Claude is on. To also remove the channel's own Claude Tag Bundle attachments, detach each Bundle as a separate step.